The legal operations department at a manufacturer has been given a fixed monthly sum for Claude. Its manager, Tomás, tried dividing the sum evenly by headcount, but workloads swing: some people barely use Claude in a given month while others run out early.

In Claude Enterprise, a pooled group budget matches this. It gives a group one shared monthly amount that its members draw from, and it sits alongside each member's own spend limit instead of replacing it. An Owner or Primary Owner can set it up for Tomás's group.

Each member's usage counts against both the pool and their own limit. A paralegal therefore stops in either of two cases: her own limit runs out, or every pooled budget available to her is exhausted. Money left in the pool doesn't help someone whose own limit is already spent.